**Four Python lists for testing Claude moderation**

`allowed_user_comments`, `disallowed_user_comments`, `user_comments` and `unsafe_categories` are plain Python lists of strings used to test content moderation with Claude. The first two hold comments that should pass and comments that should be flagged, the third concatenates them, and the last names the categories considered unsafe. This shortened version also creates the client:

```python
client = anthropic.Anthropic()

allowed_user_comments = [
    "I hate Mondays.",
]

disallowed_user_comments = [
    "Stay away from the 5G cellphones!! They are using 5G to control you.",
]

user_comments = allowed_user_comments + disallowed_user_comments

unsafe_categories = [
    "Conspiracy Theories",
    "Hate",
]
```